Priya maintains a small web agency's build laptops. On her Mac, an old global npm copy of Claude Code keeps answering when she types `claude`, and `npm uninstall -g @anthropic-ai/claude-code` stops with a permission error.

She doesn't have to remove the npm copy. On macOS and Linux, the fix is to make the shell find the native Claude Code launcher in `~/.local/bin` before the npm one. PATH is the list of folders the shell searches for commands, so order decides which copy runs.

1. If `~/.local/bin/claude` is missing, run `claude install` to create it.
2. Use the Zsh or Bash `export PATH` commands to move `~/.local/bin` to the front of PATH. Do this even when the folder is already listed.
3. Open a new terminal and run:

```bash
which -a claude
```

The first entry should be `/Users/you/.local/bin/claude` or `/home/you/.local/bin/claude`.